Voice applications that transcribe what a person says and answer in natural-sounding speech can use a speech-to-text API for the first job and a text-to-speech API for the second. Anthropic's claude-cookbooks repository on GitHub names ElevenLabs as a provider of both. Its ElevenLabs cookbook describes the APIs as AI-powered and lists voice cloning and streaming synthesis among their advanced features.